**`inferenceBedrockBaseUrl`**

`inferenceBedrockBaseUrl` is a string key in Claude Desktop on 3P (Claude Desktop set up for third-party inference), available since version 1.2581.0 and labeled **Bedrock base URL**. It is meant for VPC endpoints or gateway proxies. The value consists of `https://`, the host, and any path that the host needs. Amazon's Bedrock Mantle hosts need the `/anthropic` path, for example `https://bedrock-mantle.us-east-1.api.aws/anthropic`.